Once Anthropic's regulatory-legal plugin (in the claude-for-legal repository) has surfaced a gap between a regulation and a team's policy library, the user can ask for proposed wording that would close it. What comes back is a marked-up redraft of the policy, intended as a first draft to be reviewed internally, with the original policy documents not edited directly. The skill that produces it is `/regulatory-legal:policy-redraft`.